**Reco in the Claude marketplace**

Reco appears in the Claude marketplace as a connector described as "SaaS & AI security context for AI-native investigations". It works through Reco's MCP server (MCP is the Model Context Protocol), which links Claude directly to a customer's tenant, meaning that customer's own Reco environment.

Once the connection is in place, a user can ask Claude about live security data in plain language. Reco's listing gives five examples of the data that can be queried this way: threat alerts, posture issues, identities, OAuth grants and discovered agents.

Querying is only part of what the connector supports. Claude can also take action through Reco's MCP server, and the listing offers two illustrations: adding comments and updating a role.

What Claude can reach depends on the credential used to connect, and two kinds are available. An OAuth connection mirrors the permissions that the user already holds in Reco. A scoped API key is the option meant for automated workflows. According to Reco's listing, one limit applies to both: "either way, access never exceeds what that credential is already authorized to see." By that account, someone who connects with OAuth and asks about threat alerts gets answers bounded by their existing Reco permissions, and an automated workflow is bounded by what its API key is authorized to see.